"The Work is the Conversation" is an essay by Jaime DeLanghe, Chief Product Officer at Slack. In it she extends her long-held case for working in the open to AI agents. Her argument is that the conversation around the work is the context agents need in order to be useful, and to finally help achieve the decades-old goal of turning scattered knowledge into productivity.